`created_at_gte` and `created_at_lte` are optional string arguments of the `anthropic_beta_bedrock_agents` data source in the public beta Anthropic Terraform provider. Both filter agents by when they were created. With `created_at_gte`, the results are agents created at or after the given time; with `created_at_lte`, they are agents created at or before it. Each bound is inclusive, so an agent created exactly at the given time is returned.

```
created_at_gte (String)
created_at_lte (String)
```